In the usage report of the legacy Usage and Cost API, `service_account_id` identifies the Anthropic-managed service account (`svac_...`) that certain Claude Managed Agents (beta) sessions are reported under. The sessions in question are those started by a deployment or with a workspace key. This usage has no value in two other fields: `api_key_id` is `null`, and `account_id` is `null` too.